**Managing files that Skills have generated**

A developer working with documents created by Claude Skills may want to see which files exist, check one file's details, fetch its bytes, or remove it. The Claude Skills Cookbook maps each task to a Files API call in Python. Seeing every file, with its name and creation time, means iterating over the `data` attribute returned by `client.files.list()`. Details come from `client.files.retrieve_metadata(file_id=...)`, binary content from `client.files.download(file_id=...)`, and removal from `client.files.delete(file_id=...)`.

```python
files = client.files.list()
for file in files.data:
    print(f"{file.filename} - {file.created_at}")
```